An engineering manager wants Claude Code to see his calendar when planning a release. He hand-added an MCP (Model Context Protocol) server at `gcal.mcp.claude.com`, and every sign-in attempt ends with a message that it "is Anthropic-hosted and doesn't support local OAuth".

The fix has two steps, in this order. First he deletes his own entry:

```bash
claude mcp remove <name>
```

Removal comes first because a manual entry at the same URL can hide the claude.ai connector. Next he opens claude.ai/customize/connectors (Settings → Connectors on claude.ai) and connects the calendar service there, making sure he is signed in to the same account he uses in Claude Code. Once the service is connected, it appears in Claude Code automatically, provided Claude Code's active authentication method is a claude.ai subscription login.